A board-game publisher's rules bot rereads the same cached rulebooks on nearly every question. Its developer sees higher headline prices for Claude Fable 5.2 than for Claude Opus 5 and assumes that the bill will rise by 60 percent.

The prices move in two directions (USD per million tokens):

| | Claude Opus 5 | Claude Fable 5.2 |
|---|---|---|
| Input | $5 | $8 |
| Output | $25 | $40 |
| Prompt cache reads | $0.50 | $0.20 |

Suppose a month has 100 million cache-read tokens, 5 million input tokens and 2 million output tokens on either model. Those three lines total $50 + $25 + $50 = $125 on Claude Opus 5, and $20 + $40 + $80 = $140 on Claude Fable 5.2. The cheaper cache reads offset much of the increase for this bot. Real token counts need measuring, since thinking is always on for Claude Fable 5.2.